**Q: An hour ago I moved our environment from `unrestricted` to `limited`, yet a long-running agent still seems to reach outside hosts. Did the change fail?**

Not necessarily. In Claude Managed Agents (beta), a session that was already running when you tightened its cloud environment can keep the old limits until it ends. Your long-running session may still be working under the earlier `unrestricted` networking.

Tightening an environment takes two follow-up steps: stop the sessions that were already running, and start new ones. Do this after any tightening, such as trimming `allowed_hosts` (the hosts a `limited` environment opens to the sandbox) or turning off `allow_package_managers`. Until an old session ends or you stop it, assume that it can still reach whatever it could reach before.